A waiting server tool is a call such as web search that the Claude Messages API defers until your client tools have run. Your agent loop need not look for one, provided it treats every `tool_use` response the same way: echo the `content` unchanged, reply with `tool_result` blocks only, and resend the same `tools`. A `container` ID or `mcp_servers` must also be sent where they apply, and Resumable Messages (beta) has separate steps. Python SDK, with your own `execute_tool` function:

```python
while response.stop_reason == "tool_use":
    results = [
        {"type": "tool_result", "tool_use_id": block.id,
         "content": execute_tool(block.name, block.input)}
        for block in response.content if block.type == "tool_use"
    ]
    messages.append({"role": "assistant", "content": response.content})
    messages.append({"role": "user", "content": results})
    response = client.messages.create(
        model="claude-opus-5-6", max_tokens=1024, messages=messages, tools=tools
    )
```